`workflow_run_id` tells you whether a session thread in Claude Managed Agents (beta) belongs to a workflow run. It holds a value on a run's threads and nowhere else; on all other threads it is `null`, or `None` in Python. The Java SDK names it `workflowRunId`, the PHP SDK `workflowRunID`, and the C# and Go SDKs `WorkflowRunID`.